**I carried over a small output token limit from my old chatbot config. Now I'm running Claude Opus 4.8 at `xhigh` with subagents. Is that limit fine?**

Raise it. When Claude Opus 4.8 runs at `xhigh` or `max` effort, the two highest levels of the setting that trades intelligence against token spend, it needs a large max output token budget. That budget gives the model room to think and to act across its subagents and tool calls. The recommended starting point is 64k tokens. Treat that figure as a baseline and tune from there based on how your workloads behave.